`.Value` exposes the concrete type behind an item in the C# SDK for Claude Managed Agents (beta), and a stream loop uses it at two levels. On each event from `stream.Enumerate()`, `e.Value` is what the `switch` matches. Inside a `BetaManagedAgentsAgentMessageEvent`, each entry of `Content` has its own `.Value`, which is projected with `Select` and then filtered to `BetaManagedAgentsTextBlock` to reach the text.

```csharp
await foreach (var e in stream.Enumerate())
{
    switch (e.Value)
    {
        case BetaManagedAgentsAgentMessageEvent message:
            foreach (var text in message.Content.Select(b => b.Value).OfType<BetaManagedAgentsTextBlock>())
                Console.WriteLine(text.Text);
            break;
    }
}
```